A contractor, Lena, joins a game studio on Monday to work on dialogue tooling. Her manager, Kofi, wants to give her access to that project's area in the Claude Console, but nobody has yet invited her to the studio's account.

The project area is a Workspace, a space inside a Console organization that separates API resources by use case. Order matters here: a person must already be a member of the Console organization before they can be added to a Workspace. Lena therefore has to be added to the organization first.

Once she is a member, the Workspace assignment happens on the Members page at platform.claude.com/settings/members. Kofi clicks "Add to workspace," then selects three things: the Workspace, Lena as the organization member, and her Workspace role. Clicking "Add to workspace" again confirms it.